**Why Anthropic merged Claude Cowork and chat**

Before September 2026, a person using Claude had to pick a place for each job. Anthropic had built Claude Cowork as a separate place for bigger work and Claude Design as a place for visual work, alongside ordinary chat. By Anthropic's account, people used both Cowork and Design but reported two problems. Deciding where a task belonged was frustrating, and work started in one product did not carry into the other.

Anthropic's answer, announced on September 16, 2026, was to stop asking users to choose. Cowork and chat merged into a single Claude that accepts a quick question as readily as a delegated report, and that carries on with the work after the user's laptop is closed.

The sorting that users once did by hand moved to Claude. According to Anthropic, Claude can now figure out what a task needs, which makes the capabilities of Cowork and Design available from any conversation. The context, skills, and connectors that a user already has come along, so a request does not begin from an empty workspace.

The announcement included one user's description of multi-step work handed to Claude. Andrew Keller, a senior economist, said: "I could have Claude pull up [my legal research database], and it would pull all the cases, read them, figure out which other cases I might need, download them, and store them in a folder for my personal review." In his description, Claude does the retrieval, reading, and filing, and Keller reviews what ends up in the folder.